The Claude Team plan for scientists works through principal investigators (PIs). Once verified, a PI qualifies for a Claude Team subscription plan and can then add members of the research team in one of two seat types: Standard seats, which are free, or Premium seats, which cost $15 per month. Anthropic says that 10,000 scientists around the world can get Claude at no cost to start this way, subject to limited availability.